**Telling Claude what tools it can request**

For Claude to ask for one of your tools through the Claude API, the request has to say what the tool is called, what it does and which inputs it takes. Those three pieces go in `name`, `description` and `input_schema`, the last written as a JSON schema. The definitions are gathered into a list and passed as the `tools` array, as in this Anthropic Python SDK call:

```python
import anthropic

client = anthropic.Anthropic()

response = client.messages.create(
    model="claude-sonnet-5",
    max_tokens=1024,
    tools=[{
        "name": "get_weather",
        "description": "Get the current weather for a city.",
        "input_schema": {
            "type": "object",
            "properties": {
                "city": {"type": "string", "description": "The city to get weather for"}
            },
            "required": ["city"],
        },
    }],
    messages=[{"role": "user", "content": "What should I wear in Austin today?"}],
)
```